# Recipe: collecting line-by-line JSON records from Claude Sonnet 5.5 in Python

**Use when** structured outputs can't be used, the prompt asks Claude Sonnet 5.5 on the Claude API for one JSON record per line, and the reply may include working or a draft.

```python
import json
import re

decoder = json.JSONDecoder()
SEPARATORS = re.compile(r"[ ,\r\n]*")

def last_run(blocks, stop_reason):
    if stop_reason == "max_tokens":
        return None  # failed response
    text = "".join(b["text"] for b in blocks if b["type"] == "text")
    run, prev_end, i = [], None, 0
    while i < len(text):
        if text[i] not in "{[":
            i += 1
            continue
        try:
            value, end = decoder.raw_decode(text, i)
        except json.JSONDecodeError:
            i += 1
            continue
        if prev_end is not None and SEPARATORS.fullmatch(text, prev_end, i):
            run.append(value)
        else:
            run = [value]
        prev_end = i = end
    return run
```

**Selecting by type.** `blocks` is the response's list of content blocks. Indexing the first one is unsafe: with adaptive thinking, Claude Sonnet 5.5 can lead with a `thinking` block whose `thinking` field is empty under the default `display: "omitted"`, and with `between_tools` (no up-front thinking) it can lead with a progress-update `thinking` block.

**Skipping nested values.** After a successful parse, `i` jumps to `end`, so objects inside a record aren't counted as records.

**Keeping the last run.** A value joins the run only when spaces, commas or line breaks alone separate it from the previous one. Any other text starts a new run, which drops an earlier draft followed by prose. Claude Sonnet 5.5 occasionally writes a draft, and a slice from the first `{` to the last `}` would include it along with the final JSON. For a single-value answer, take the run's last item.

**Afterward,** verify that the records have the expected fields and retry once if they don't. Testing found this approach made nearly every response usable, with accuracy unchanged.